**Alias vs. pinned snapshot for Claude model names: where is that explained?**

The Claude Platform documentation has a page called "Model IDs and versioning" that covers how model IDs, aliases and pinned snapshots work:

https://platform.claude.com/docs/en/about-claude/models/model-ids-and-versions

A model ID is the string that identifies a Claude model on a given platform, and it can differ between platforms. Claude Fable 5, for example, is `claude-fable-5` on the Claude API, Microsoft Foundry and Claude Platform on AWS. On Amazon Bedrock the same model is `anthropic.claude-fable-5`, and on Amazon Bedrock (bedrock-runtime) it is `global.anthropic.claude-fable-5`. Consult the versioning page when you want to understand how such IDs relate to aliases and pinned snapshots.